**`params.add_message(message)` versus `message.text()` under compaction (Rust)**

`params = params.add_message(message)` is how the Claude API Rust SDK carries a reply forward when compaction, a beta feature (header `compact-2026-01-12`), is on. It adds the whole response message to the request parameters, compaction blocks included. By contrast, `message.text()` gives only the text, so a history built from it has lost those blocks. Declare `params` with `let mut` so that it can be reassigned.

```rust
let message = client.beta().messages().create(&params).await?;
params = params.add_message(message); // compaction blocks are kept
```